A tech lead wants reviewers to notice the one line in a mail function that can throw. The html-plan plugin's `doc-code` block supports pins, small markers attached to a line. `<doc-pin line="N">` uses the number displayed in the gutter, and `old="N"` targets a removed line. `tone` is `info`, `warn`, `risk` or `ok`. A pin says what the line is, in a clause.

```html
<doc-code src="server/src/mail/send.ts" lines="20-34" hl="27">
  <doc-pin line="27" tone="warn" title="Throws on a refused address">The worker must catch this.</doc-pin>
</doc-code>
```

The skill says a block should run 10 to 25 lines. Other attributes shape the display: `hl="4-5,9"` highlights lines, `wrap` soft-wraps long ones, `caption` places a line under the header, and `collapsed` makes the block start closed.